**Q: In the initiating-coverage skill, the valuation tabs sit in the same workbook as the financial model, don't they?**

They do. In the equity-research plugin of Anthropic's anthropics/financial-services repository, the Task 2 file `[Company]_Financial_Model_[Date].xlsx` holds both the original modeling tabs and the valuation tabs that Task 3 adds. That single Excel file contains all quantitative data needed for report assembly. The Task 5 (Report Assembly) workflow tells Claude to open it with the XLSX skill, which reads Excel files, and confirm that six tabs exist: Revenue Model, Income Statement, Scenarios, DCF, Sensitivity Analysis and Comparable Companies.